**After I delete a group's Claude Code managed settings through the API, I still have to take the group out of the ordering myself, don't I?**

No, the delete handles that. In the Claude beta API, deleting an RBAC Group's Claude Code managed settings also removes the group from `rbac_group_order`, the organization's RBAC Group order. Each group's settings live at one path that accepts three methods: `GET` retrieves them, `POST` creates or replaces them, and `DELETE` removes them.

```
GET    /v1/organizations/claude_code/managed_settings/rbac_groups/{rbac_group_id}
POST   /v1/organizations/claude_code/managed_settings/rbac_groups/{rbac_group_id}
DELETE /v1/organizations/claude_code/managed_settings/rbac_groups/{rbac_group_id}
```